**Choosing a valid plugin name**

`deploy-helper` is an acceptable plugin name for a Claude Enterprise upload, whereas `Deploy_Helper` fails for its capitals and its underscore. Names allow hyphens, digits and lowercase letters from any alphabet, with a ceiling of 64 characters; spaces and other punctuation are refused. The value goes in the required `name` field of the manifest, which the Plugins API expects once per upload at `.claude-plugin/plugin.json`. In that file, `description` is capped at 500 characters and `displayName` at 64.